Reviewers at a fitness startup argue over whether Claude's workout plans pass, since one counts squats as a pulling exercise and another marks plans down for including stretching. The Claude Cookbook recipe "Building evals" (March 3, 2024) includes a workout question whose golden answer, the instructions given to the grader, settles such points in advance.

It requires 50 or more reps of pulling leg exercises, 50 or more reps of pulling arm exercises, and ten minutes of core work. Stretching or a dynamic warmup is optional, and any other meaningful exercise is forbidden. Examples mark the boundary: deadlifts count but squats do not, and rows count but presses do not, because squats and presses are pushing exercises. The startup can write its grading instructions in that pattern, listing what is required, optional and forbidden, with examples on each side.